The Usage and Cost Analytics API is regional in scope on Claude Platform on AWS: each request covers the workspaces of one region only. A complete usage or cost profile there takes one query for every region that the application's code uses, with the results then added together.